A customer success manager is tempted to let an assistant operate her browser, with one fear holding her back: a half-finished email going out to a client, or a form being filed under her name while she is looking elsewhere.

Claude in Chrome, available to all paid plan users, pauses at exactly those moments. Before it clicks "send," "publish," "post," "submit," or a similar action button, it asks for approval. That covers sending emails, posting to social media, submitting forms and messaging other people on her behalf. When she has Claude prepare call records for Salesforce, she can also state the expectation in her prompt with "Do not submit. Show me everything for review before saving to Salesforce."